Capturing unprocessed Zoom audio and video on Windows follows the API used on Linux, according to the Raw Recording guide in the Zoom plugin, and the application subscribes once it has joined the meeting. To ask for 720P frames, the guide's example configures the video helper first and subscribes to a user's video second:

```cpp
auto* pVideoHelper = GetRawdataRendererHelper();
pVideoHelper->setRawDataResolution(ZoomSDKResolution_720P);
pVideoHelper->subscribe(userId, RAW_DATA_TYPE_VIDEO, new VideoRawDataDelegate());
```

Here `VideoRawDataDelegate` is the application's frame callback class, and the resolution setter is `setRawDataResolution`.